**`ping` removed by SEP-2575**

`ping` is removed in both directions by SEP-2575, a Final Model Context Protocol (MCP) proposal created 2025-06-18. Server-to-client ping goes because servers can no longer independently send requests. Client-to-server ping goes because any normal RPC call already proves that the server is alive. Connection-health checks are left to the transport layer, which handles them more appropriately through HTTP keep-alives, SSE (Server-Sent Events) comments and STDIO process status. SEP-2575 is preserved as a historical record, and the current MCP specification is the authority.